The "Zero Trust for AI agents" guide from Anthropic lists four topics that it covers. It explains how to establish secure foundational capabilities through a tiered framework and how to identify trending threats with practical mitigation strategies. It also covers how to build an implementation workflow for deploying agents securely, and how to run defensive operations at the speed autonomous threats demand.